A written description is only one way to begin a 3D model with Claude, because a photo, a sketch, or a CAD file also works as a starting point. Once a model exists, the person making it can either request changes from Claude or adjust it themselves. These starting inputs and ways of editing make up the "Design it" step of Claude 3D Builds, which Anthropic offers in beta.